**Q: I assumed Managed Agents sessions only work with the newest Claude models. Our agents use `claude-sonnet-4-6` and `claude-haiku-4-5-20251001`. Must we upgrade?**

No, both are supported. Session operations in Claude Managed Agents (beta) cover these 20 models:

- Fable: `claude-fable-5-2`, `claude-fable-5-1`, `claude-fable-5`
- Mythos: `claude-mythos-5-2`, `claude-mythos-5-1`, `claude-mythos-5`, `claude-mythos-preview`
- Opus: `claude-opus-5-6`, `claude-opus-5-5`, `claude-opus-5`, `claude-opus-4-8`, `claude-opus-4-7`, `claude-opus-4-6`, `claude-opus-4-5-20251101`
- Sonnet: `claude-sonnet-5-6`, `claude-sonnet-5-5`, `claude-sonnet-5`, `claude-sonnet-4-6`
- Haiku: `claude-haiku-5-5`, `claude-haiku-4-5-20251001`

If you later want to try another model from this list, pick it when you create the session, using a `model` override. An existing session's model can't be changed.